Scope decides whether a Claude key can read or change rate limits. A service account key or personal key works when it is scoped to the whole organization, and it can do only what its service account or user is permitted to do. A key scoped to just one workspace, including a workspace key, fails. The other accepted options are a Console Admin API key and an `org:admin` access token. These are the Admin API credentials that the Rate Limits API requires.